**Automatic or manual connection handling in the Python Claude Agent SDK**

A client that carries a multi-turn conversation needs its connection opened before queries and closed afterward. In the Python Claude Agent SDK you can leave both steps to the SDK by wrapping your queries in an `async with` block, or you can perform them yourself through the `connect()` and `disconnect()` methods. Both styles belong to the same class, `ClaudeSDKClient`.

```python
async with ClaudeSDKClient(options=options) as client:
    await client.query("Analyze the auth module")
    async for message in client.receive_response():
        print(message)
```